**`external_key_id` and key rotation**

`external_key_id`, the Workspace field that points to a customer-managed encryption key (CMEK) configuration, does not change when key material is rotated. The field, available in the Claude API's beta Create Workspace endpoint (`POST /v1/organizations/workspaces`), is write-once: after a key is attached, it cannot be detached or replaced. Rotation therefore happens on the underlying key in your cloud KMS, and the Workspace continues to reference the same ID.